**`TURN_CAP` and `TURN_CAP_MESSAGE` in a Python agent loop**

In the Claude Cookbook's Python claims desk agent for the Claude API, `TURN_CAP` is 16, the most model calls the loop may make. `TURN_CAP_MESSAGE` is the last-call message, appended to each entry of `results` after the 15th call to tell the model that its next call is its last. Both are defined in the cookbook's `desk_agent`, not in the API.

```python
while len(calls) < desk_agent.TURN_CAP:
    ...
    if len(calls) == desk_agent.TURN_CAP - 1:
        results = [f"{r}\n\n{desk_agent.TURN_CAP_MESSAGE}" for r in results]
```